Dozens of deployed services at a hotel-concierge chatbot company already point at one Claude Platform workspace. The team lead would prefer to upgrade it in place and assumes that the steps for making a new workspace apply.

They don't. To use an existing workspace for Enterprise Frontier Safeguards (EFS), a company follows a separate procedure called Existing workspaces and Legacy ZDR (Zero Data Retention) instead of the creation steps.

Reuse carries a tradeoff involving Access Transparency, which records when Anthropic personnel access covered data and turns on permanently with EFS. If the workspace carries traffic, as this one does, some requests can stay uncovered by Access Transparency for as long as they're kept. EFS also turns off Anthropic Human Review, and existing Claude Managed Agents sessions in the workspace stop accepting new messages.